Beta headers for Claude Managed Agents dreams are assigned by the kind of call being made:

| Call | Beta header |
| --- | --- |
| Dream endpoints | `dreaming-2026-04-21` |
| Session calls | `managed-agents-2026-04-01` |
| Memory store calls | `agent-memory-2026-07-22` |

A dream is a research preview job that reads a memory store and past sessions and outputs a reorganized store, so working with one can touch all three kinds of call. The SDK picks the correct header each time.